**Q: I'm new to this. When I run the support-ticket router from the Claude Cookbook, can I see how it decided, or do I only get the final reply?**

You see the decision as well. The Python `route()` function in the "Basic workflows" notebook (December 19, 2024) first prints the available routes, here `['billing', 'technical', 'account', 'product']`. After the selector LLM call, it prints a "Routing Analysis" with the reasoning and then the chosen route:

```python
print("Routing Analysis:")
print(reasoning)
print(f"\nSelected route: {route_key}")

selected_prompt = routes[route_key]
return llm_call(f"{selected_prompt}\nInput: {input}")
```

Here `routes` maps team names to specialist prompts, and `llm_call` is the LLM helper imported from the notebook's `util` module. The specialist's reply is the function's return value; the example's ticket loop prints it. This happens for every ticket.